**Q: Our admin set a new spend cap, and the compliance feed shows `limit_usd: 50000`. Did someone really create a $50,000 limit?**

No, that value is $500. In the Claude Compliance API activity feed (`GET /v1/compliance/activities`), the `platform_spend_limit_created` activity records that an org-level fixed-dollar spend limit was created, and its `limit_usd` field holds the threshold in USD cents. The name suggests dollars, but the unit is cents, so divide by 100 before you show it as a dollar amount. The relevant fields for a $500 limit look like this:

```json
{
  "type": "platform_spend_limit_created",
  "limit_usd": 50000
}
```

`limit_usd` is optional and can be `null`, so check that it holds a number before you do the arithmetic.